**Do I extract a PDF's text myself and paste it into the prompt string for Claude?**

That step isn't required. The Messages API, which is the Claude API's interface for sending messages, accepts the PDF itself as a content block with `"type": "document"`. The block's `source` says where the file comes from, and there are three kinds:

- a URL, for a PDF hosted online
- base64-encoded data, carried inside the request
- a `file_id`, the identifier of a file uploaded through the Files API

Check your platform before choosing, because it determines which of the three kinds you can use. Amazon Bedrock, for example, takes base64 sources only.